**My Admin API call to attach our S3 bucket to a workspace failed with `human_review_on_with_external_storage`. What did I miss?**

Anthropic Human Review is still on for that workspace. Enterprise Frontier Safeguards (EFS, in beta) needs it off when a workspace uses customer-owned storage, and in the Admin API an attach alone doesn't turn it off. Set `human_review` to type `disabled` in the same request that attaches the bucket. In Python:

```python
client = anthropic.Anthropic()

workspace = client.beta.organization.workspaces.update(
    "wrkspc_01JwQvzr7rXLA5AGx3HKfFUJ",
    inference_data_privacy={
        "safeguards_storage": {
            "type": "external",
            "external_storage_id": "estrg_01SDCCSbTxrXDpWc1phhtcfK",
        },
        "human_review": {"type": "disabled"},
    },
    betas=["efs-2026-10-01"],
)
```

With review disabled, your own team reviews the workspace's Safety Cases.